A list of open corrective actions cannot come from a single skill run, because that run only knows about the one nonconformance report (NCR) it is handling. Claude for Manufacturing, a reference plugin in anthropics/claude-plugins-official, solves this by accumulating rows. Every NCR or 8D run adds its own row to a collection named `ncrs` and then regenerates a page from all the rows stored there. That regenerated page is the live dashboard called the Quality Register.